Subtitle files for an indie film distributor get their timing and wording corrected by Claude Opus 4.1, which opens and edits them directly. The Python app also has code for stepping back one edit. The developer is now porting it to Claude Opus 5.6.

The app uses the text editor tool, and Claude Opus 5.6 accepts only its `text_editor_20250728` version. Both the type and the tool name change:

```python
# Before
tools = [{"type": "text_editor_20250124", "name": "str_replace_editor"}]

# After
tools = [{"type": "text_editor_20250728", "name": "str_replace_based_edit_tool"}]
```

The step-back code relies on the `undo_edit` command, and any code that uses that command has to be removed during the move. If the app also declares `code_execution_20250522`, perhaps to calculate timestamp shifts, the developer should consider upgrading it to `code_execution_20260521` as well.